Thinking blocks in a conversation's history do not have to be stripped out before a refused Claude batch request (stop reason `refusal`) goes to another model. They can stay where they are. The request's settings are a separate matter: they must fit the second model, so the developer should check them before submitting the retry.